**In Anthropic's "Claude Tag on-call" webinar demo, I assume an engineer has to ask Claude to investigate once the alert goes off?**

No. In the incident demo described for that webinar, an alert fires in a Slack channel and Claude starts without anyone typing a prompt. It reads the logs, repos and runbooks, then posts a first read with likely causes. According to Anthropic's description, a short instruction is what makes Claude act on its own, and the webinar planned to show that instruction when it rewound through each step. Claude Tag is Claude in Slack as a teammate, and people approve every action.